**Q: I'm new to payer work. How does Anthropic's Prior Authorization Review Skill check that the ordering doctor is legitimate and still practicing?**

It relies on the NPI MCP Connector, one of three connectors required by the prior-auth skill in the anthropics/healthcare repository. An NPI is the 10-digit identifier collected for the ordering provider. The connector offers two tools, `npi_lookup_provider(npi="...")` and `npi_verify_credentials(...)`, which serve to verify a provider's credentials, specialty, license state and active status. During intake, the skill has Claude make this call for a real NPI:

```python
npi_lookup_provider(npi="[provided_npi]")
```

After a successful call, the skill displays the verified provider's name and specialty.